Ingrid looks after cloud infrastructure for a media company. Bucket policies there change weekly, and she has no signal when a bucket connected to the company's Claude API organization stops passing Anthropic's check.

The Claude API's beta webhooks supply that signal through two event data types about External Storage. `BetaWebhookExternalStorageFailedEventData`, with `type: "external_storage.failed"`, reports an External Storage whose bucket failed Anthropic's check. `BetaWebhookExternalStorageRecoveredEventData`, with `type: "external_storage.recovered"`, reports one whose bucket passes the check again.

The fields of both are `type`, `external_storage_id` (an `estrg_...` ID), `organization_id` and `id`. Ingrid raises an alert on the failed event and clears it on the recovered event with the same `external_storage_id`, leaving the deprecated `id` aside. Because there is no `workspace_id` on these types, her per-workspace routing needs a separate rule for them.